**When I write a decision doc with the doc-coauthoring skill, I assume Claude will want to begin with the summary, since it's at the top. Correct?**

No. The doc-coauthoring skill, in Anthropic's anthropics/skills repository, says "Summary sections are best left for last." When the document's structure is clear, the skill tells Claude to ask which section you would like to start with and to suggest whichever one has the most unknowns. For a decision doc, that is usually the core proposal. For a spec, it is typically the technical approach. The remaining sections are worked through afterward. This ordering advice belongs to Stage 2, Refinement & Structure, the stage in which the document is built one section at a time.